**Design note: a desktop app's Linked billing button and the support team's briefing**

A team building a desktop app wants to offer Linked billing through Claude Platform OAuth. Claude Platform OAuth is a Beta Service, meaning prerelease software whose endpoints, parameters and behavior can change during the beta, and it might not be suitable for production use. This note records three decisions.

*The logo.* The app draws its interface without HTML, so its button uses the file `claude-logo.svg`. The logo stays hidden from screen readers, because the button's words already name it.

*The look.* The Linked billing button has the same design as the Claude sign-in button, and only two things about it may change: its size and the choice of light or dark. The team picks the dark button, which has a `#141413` background, `#FAF9F5` text, a `#73726C` border, a `#262624` background on hover and a `#D97757` logo. With 14-pixel text, the button is 40 pixels high, the logo is 20 by 20 pixels, and a 10-pixel gap separates the logo from the words. If the team enlarges the button, every size scales with the font size except the border and the focus outline.

*The support briefing.* The button is only one of the things that customers encounter. Under Linked billing, an application's customers also see an approval page, spend caps and emails. A developer who knows these three is better placed to support the customers who see them, so the team adds all three to the material that its support staff study. Because behavior can change during the beta, the team dates that material and plans to recheck it.